**IP, enrollment, region, remote session, timeout and storage error details objects**

`BetaIPNotInAllowedRangeErrorDetails` is one of six error details objects listed here from the Claude API's Beta reference. An error details object holds an `error_code` field fixed to one identifying string, shown after each name:

- `BetaIPNotInAllowedRangeErrorDetails`: `ip_not_in_allowed_range`
- `BetaOrganizationNotEnrolledInBetaErrorDetails`: `organization_not_enrolled_in_beta`
- `BetaRegionNotSupportedErrorDetails`: `region_not_supported`
- `BetaRemoteSessionsNotEnabledErrorDetails`: `remote_sessions_not_enabled`
- `BetaRequestBodyTimeoutErrorDetails`: `request_body_timeout`
- `BetaStorageInUseErrorDetails`: `storage_in_use`